An agent pinned to one inference geography loses that pin in any Claude Managed Agents (beta) session whose `model` override doesn't repeat it. The session then follows the workspace's `default_inference_geo`, because a `model` value in `agent_with_overrides` replaces the agent's entire `model` object. To fix the geography that serves the session's model requests, the override must carry it, and creation validates the value against the workspace's `allowed_inference_geos`. The field to include is `inference_geo`, spelled `inferenceGeo` in Java and PHP and `InferenceGeo` in C# and Go.